Two memory stores in the same workspace may carry the same name, because names of these containers for agent memories need not be unique there. The limits that do apply concern length and content: between 1 and 255 characters, with no control characters. These rules govern the String argument `name`, the single argument that the Anthropic Terraform provider requires when declaring an `anthropic_beta_memory_store` resource.